An open-source maintainer named Tomás wants each contributed file linted, read closely, checked against house standards and written up in the same report format. The command-development reference in Anthropic's plugin-dev plugin (plugin-features-reference.md) shows a Claude Code plugin command that does all four and merges the results:

```markdown
---
description: Comprehensive code review workflow
argument-hint: [file-path]
---

File to review: @$1

Execute comprehensive review:

1. **Static Analysis** (via plugin scripts)
   !`node ${CLAUDE_PLUGIN_ROOT}/scripts/lint.js $1`

2. **Deep Review** (via plugin agent)
   Launch the code-reviewer agent for detailed analysis.

3. **Best Practices** (via plugin skill)
   Use the code-standards skill to ensure compliance.

4. **Documentation** (via plugin template)
   Template: @${CLAUDE_PLUGIN_ROOT}/templates/review-report.md

Generate final report combining all outputs.
```

Here `$1` is the first argument, `@` marks a file reference, the `` !` `` syntax executes bash, and `${CLAUDE_PLUGIN_ROOT}` resolves to the plugin directory's absolute path. For this to work, the agent must be defined in the plugin's `agents/` directory and the skill in its `skills/` directory.